Marketing and sales teams are the audience for the next steps that, per the Livestorm plugin's Claude marketplace listing, come out of raw event data. The listing says Claude produces them by cross-referencing registration records, attendance and session activity, and that this happens within one conversation. This description is the listing's own account of what the Livestorm plugin enables.